**Read-only tools that run without a prompt in Plan mode**

A user in a Plan mode Code session of Claude Desktop on 3P, version 20.12914.0 or later, may see Claude call an MCP server's or built-in connector's tool with no prompt. That happens when the server marks the tool read-only, the call was allowed on review, and the configuration doesn't set the tool to `ask`. Shell commands in Plan mode get the same kind of review. The reviewer in both cases is the safety classifier of Auto mode, which takes on these Plan mode decisions while Auto mode is available.